A restaurant group's purchasing agent placed a far larger order than anyone intended, so management wants its ordering tool gone today. Dozens of sessions are in progress, and the developer has pinned each one to its existing tool list so that Claude's earlier reasoning stays usable.

That pinning is the normal rule for preserved thinking on the Claude API: a replayed `thinking` block is valid only while the conversation before it, including `system` and `tools`, is unchanged. Safety changes are not held back by the rule. A tool removed or an instruction changed for safety must reach running conversations as well as new ones.

The change is delivered by appending. The developer leaves `tools` as last sent and appends a `tool_removal` block for the ordering tool. A changed instruction, such as requiring a manager's approval, goes in an appended system message while `system` stays untouched.